**Q: My Stop hook in Claude Code kept Claude working for a while, and then the turn ended with a warning about blocking too many times. I thought a Stop hook could block forever?**

It can't. Claude Code has a block cap for Stop hooks: once the hook has blocked eight times in a row, with no tool call from Claude between those blocks, Claude Code overrides it. You saw the typical symptom, where Claude carries on instead of stopping and then finishes the turn with a warning that the Stop hook blocked too many consecutive times. Have your script check `stop_hook_active` in its JSON input and exit early when it is `true`. If the hook really needs more rounds, raise the cap with `CLAUDE_CODE_STOP_HOOK_BLOCK_CAP`.